**Admin permissions in Claude Enterprise custom roles**

On Claude Enterprise plans, a custom role is a set of permissions that an organization defines and assigns to groups. Besides product capabilities, a custom role can carry admin permissions. These open specific administrative areas, such as billing or privacy, to a member who is not an Owner. They take effect only for members whose role is set to "Custom." A member with the User, Admin, Owner, or Primary Owner role keeps the access that built-in role grants.

Admin permissions are set on the Permissions tab of the role editor, where each area receives one of three levels:

- **No access:** the area does not appear in the member's organization settings.
- **Can view:** read-only access.
- **Can manage:** full read and write access, which includes view access.

A member at "Can view" sees the same pages and settings as a member who manages the area, but every control is disabled or shown as read-only. The level fits compliance reviewers, finance auditors, security teams, and anyone else who must see the configuration without changing it.

The area is the smallest unit of control. A role receives all of View or all of Manage for an area, and single pages or settings cannot be granted or restricted.

Eight areas exist, and half of them offer only one of the two access levels:

| Area | View | Manage |
|---|---|---|
| Identity & Access | Yes | Yes |
| Billing | Yes | Yes |
| Analytics | Yes | No |
| Privacy | Yes | Yes |
| User Management | No | Yes |
| Libraries | Yes | Yes |
| Directory management | No | Yes |
| Claude Design Admin | No | Yes |